**Models a gateway lists only under a provider ID**

Sometimes a gateway offers a model under nothing but the provider's identifier. Claude Code v2.1.354 and later request such a model by that provider ID, and by default use Anthropic IDs for the rest. Releases earlier than v2.1.354 sent Anthropic IDs. This handling belongs to the Claude apps gateway sign-in connection method, in which a developer signs Claude Code in to Anthropic's self-hosted gateway.